# Two engineers discuss giving Claude the browser's logs

Dana maintains an agent built on the Claude API's browser use tool (`browser_toolset_20260801`), where her application runs the browser. Ravi is reviewing her plan.

**Ravi:** Why add log access when screenshots exist?

**Dana:** A screenshot of a spinner shows a spinner. `read_network` can expose the failed request behind it, and `read_console` can expose the script error behind an unresponsive button, without repeated screenshots. Both members are optional and disabled by default, so I enable them, which makes sense only because my executor implements them and the task needs them:

```json
{
  "type": "browser_toolset_20260801",
  "configs": {
    "read_console": { "enabled": true },
    "read_network": { "enabled": true }
  }
}
```

**Ravi:** What comes back?

**Dana:** Text, one line per entry. A network line has the method, URL, status, MIME type and timing. A console line has a log, warning or error entry.

**Ravi:** The whole history each time?

**Dana:** No. Each read covers what accumulated since the previous read of that tab.

**Ravi:** Then an empty first read means a healthy page.

**Dana:** It doesn't. Entries start existing when my browser automation attaches to the tab. A tab that was already open could have had plenty of traffic before that moment and still return nothing.

**Ravi:** Do you pass the lines through untouched?

**Dana:** I filter them first. The page controls those entries, and they often contain secrets, such as tokens in request URLs. I redact credential-like values that I don't want in Claude's context, and I truncate very long entries before returning the result.